Writing an internal history of her team's tooling, Amara wants to know when Anthropic's terminal coding tool first let people attach their own commands to its events, who shaped the idea, and where a new colleague should read about it.

The feature is called hooks, and Claude Code released it in version 1.0.38. The release note gave special thanks to community input in a GitHub issue, number 712 of the anthropics/claude-code repository:

```
https://github.com/anthropics/claude-code/issues/712
```

Documentation for hooks is at:

```
https://code.claude.com/docs/en/hooks
```

Amara can therefore record 1.0.38 as the starting point for hooks, cite issue #712 as the community input that Anthropic credited, and send her colleague to the documentation address for instructions on using them.